**I'm reviewing upgrade risk for my team. Setting aside typing changes and undocumented internals, can anything else break in a minor version of the Anthropic Python SDK?**

Yes, one more category exists. The `anthropic` package may release a backward-incompatible change as a minor version when that change isn't expected to impact the vast majority of users in practice. Together with the two you named, it makes up the SDK's three exceptions to SemVer, the Semantic Versioning convention that it generally follows.

This category is defined by expected impact across all users, so it says nothing about your particular codebase. A team that uses the SDK in an unusual way could be among the few affected. For your review, that means exercising your less common code paths against each new minor release before deploying it.